**Case study: a tutoring app locks the calculator during quizzes**

A math tutoring product runs Claude Opus 5.6 on Vertex. During lessons Claude may call a `solve_equation` tool, and when a quiz starts the app must take that tool away.

The team ruled out tool search, the feature that lets Claude discover tools from a large library by itself. Nothing needed discovering here. The app knew that the mode had switched and wanted to revoke a capability, and mid-conversation tool changes, a beta, exist for that kind of explicit control.

On Vertex, as on Bedrock Mantle, the only header for the feature is `mid-conversation-tool-changes-2026-07-01`. At quiz time the app appends this message, which must sit last in `messages` or immediately before an assistant message:

```python
{"role": "system", "content": [
    {"type": "tool_removal", "tool": {"type": "tool_reference", "name": "solve_equation"}},
]}
```

Later, a teacher asked for a sharper description of the `show_hint` tool. One engineer proposed pushing it into live sessions with a `tool_addition`. That header permits additions and removals by reference, but it cannot change a tool under its existing name. Only `inline-tools-2026-09-15` allows that, and Vertex does not offer it.

A second engineer suggested editing the entry in `tools[]` directly. That would restart the prompt cache and invalidate earlier thinking blocks. Returning those blocks yields a 400 on every account on Claude Opus 5.6, as it does on Claude Sonnet 5.6, Claude Fable 5.2 and Claude Mythos 5.2, and possibly on other models that run the check.

The team instead stored the tool text with each session at creation. Open sessions kept the old `show_hint` wording until they ended, and sessions started after the release received the new wording.